If you want a different effort level to begin during a turn that Claude Code is already running, it takes two steps: change the level, then type a message and press `Enter` while Claude is running tool calls so that it gets queued. The second step is needed because a changed level starts with the next message you send. The command for the first step is `/effort`, which Claude Code executes immediately rather than holding until the turn ends.